Vibecode's mission is to democratize mobile app development by meeting users where they already are. Anthropic's case study on the company notes that the cost and time of traditional development made custom software unrealistic for many small business owners, creators, and entrepreneurs. Co-founder Riley Brown said, "Most SMB owners run their business on their phone," with SMB referring to small and medium-sized businesses. CEO and co-founder Ansh Nanda added: "For humans, 80% of their attention is on mobile. Building for mobile was obvious."